**Q: If we switch the Claude Code GitHub Action over to Bedrock, do I paste our AWS keys into the repo's secrets next to the Claude API key?**

No. When the action routes inference through Amazon Bedrock, it authenticates by OIDC identity federation, and that takes the place of a Claude API key. As a result, your repository stores no static cloud credentials.

This isn't specific to AWS. All three supported cloud providers work this way with the Claude Code GitHub Action: Amazon Bedrock (`use_bedrock: "true"`), Google Cloud's Agent Platform (`use_vertex: "true"`), and Microsoft Foundry (`use_foundry: "true"`). With any of them, the `anthropic_api_key` input isn't needed.